The infrastructure for parallel Claude Code sessions has two parts. The first is a Git repository, since the isolation between sessions comes from worktrees, which are separate checkouts on their own branches. The second is tuned permission settings, adjusted so that sessions are not left waiting on approval prompts for commands the organization considers safe.